**The `skill_name_taken` error**

`skill_name_taken` is an `error_code` returned with HTTP 409 by Create Plugin (`POST /v1/organizations/plugins`) in the Claude Plugins API for Claude Enterprise organizations. It applies to a Plugin going into the organization's library marketplace, the default destination when `marketplace_id` is omitted. The cause is that one of the Plugin's skills has the name of an organization skill that the Plugins API does not list. `details.skill_name` gives the name. Renaming the skill fixes it, and so does removing the organization skill in claude.ai.